**Q: I keep pasting chunks of our files into Claude and the results still feel generic. Is there a better way to give it context?**

Connect Claude to the places where your work lives. Anthropic's article "Using Claude Opus 5.5 as your daily driver for knowledge work," dated November 12, 2026, calls connecting Claude to your work files and systems one of the most useful steps for getting output that fits your work. The link is made through connectors, which let Claude reach those files and systems and go get what a task needs, so it is no longer limited to what you paste in. If you are on a Team or Enterprise plan, an owner has to turn a connector on before members can use it.